# Size Consensus and CAGR Consensus Compared

When several estimates of one quantity appear in source data, the calculation reference of the pitch-deck skill (Pitch Agent plugin, Anthropic's anthropics/financial-services repository) checks the combined figure, or consensus, by one of two methods. Market size uses one, and the compound annual growth rate (CAGR) uses the other.

| | Size consensus | CAGR consensus |
|---|---|---|
| Estimates kept | All of them | All but the highest and lowest |
| Range reported | Full min-max | Central cluster |
| Extremes in the example | $14.9bn and $22.1bn set the bounds | 10.6% and 22.7% are dropped as outliers |
| Middle values | $18.3bn, $21.1bn, $21.2bn | 16.4%, 17.2%, 19.0% |
| Result | $15-22bn, rounded to the nearest $1bn | 16-19%, or 16-17% as the conservative figure |

The extreme estimates therefore play opposite roles: they define a size range and they are excluded from a growth range.

The skill's verification checklist tests both kinds of result. Its consensus items confirm that all sources went into range calculations, that the method for excluding outliers is documented, that midpoints are averaged properly, and that bounds represent the actual minimum and maximum or a documented subset. Its output items confirm that the calculated result equals the stated figure (with methodology differences investigated when it does not), that rounding is applied consistently, and that results are plausible, with no order-of-magnitude errors.

General rounding principles from the same reference also apply. Ranges round down at the low end and up at the high end. Rounding should not materially change a figure, so smaller values take finer precision. Consistency across similar figures matters more than precision, and a mean or median matches the precision of its input data.